A business journalist is writing a retrospective on how an industry was covered over two decades. Before relying on a research tool in Claude, he asks how far back its material goes and which outlets it draws on.

The Claude marketplace listing for Bigdata.com answers both questions. According to the listing, Bigdata.com grounds financial research in licensed, cited content spanning 25+ years. That content includes 300+ premium news sources, and the listing names two of them: Benzinga and MT Newswires. A span of more than 25 years covers his twenty-year window, and because the content is described as cited, he has a source to check for each claim. These figures are the listing's own description of Bigdata.com's coverage.